**A command that vanished and came back**

Lucía maintains internal tooling for a small studio and had given one of her Claude Code commands the name `claude-ai`. On version 2.1.282 it stopped loading, and she is deciding whether she must rename it.

She does not need to. Claude Code 2.1.282 had reserved the `claude-ai` name, and Claude Code 2.1.283 reverted that reservation. Skills, commands and workflows with that name load again, and so do MCP servers' skills and prompts named that way.

The revert also covers permission rules. A rule written like this is an ordinary prefix rule in 2.1.283:

```
Skill(claude-ai:*)
```

The fix for Lucía is to move from 2.1.282 to 2.1.283, where her command loads under its existing name.